`confirm` has two limits as a safeguard in the browser toolset, a beta feature of Anthropic's Python and TypeScript SDKs. First, its approval applies to the page as shown in the last state report, and the page can differ by the time the call runs. Second, member (action) names do not identify consequential steps. Purchases, sent messages and accepted terms happen through `left_click`, `type` and similar ordinary members. For a person to approve those steps, the callable has to ask about these members as well.